# Four ways a math item acquires a second correct answer

A multiple-choice item is meant to have one answer that can be defended from its stem, the text that poses the question. The `k12-check-for-understanding` skill, from Anthropic's `anthropics/k12-teacher-skills` repository, tests this in a check called Gate A. It lists four recurring causes of a second defensible answer and asks Claude to look for each directly.

**Factor order.** The skill treats the order of factors as a convention, not a fact. Since `a × b` and `b × a` are the same number, a student can defend either one unless the stem says which factor names the number of groups.

**Equivalent forms.** The values `1/2`, `0.5`, `2/4` and `50%` are one answer written four ways. When two of them appear among the options, the item has two correct answers.

**A right verdict reached by invalid reasoning.** Some items offer whole statements as choices, of the kind that begin "No, because…". Several of these can carry the correct verdict and differ only in their justification. That design works only if the stem asks to be judged on the reasoning.

**Rounding, units and unstated precision.** Suppose the key, the intended answer, is correct to the tenth, and another choice is correct to the nearest whole unit. That other choice is defensible unless the stem fixes the precision.

Three of the four cases hinge on something the stem failed to say: which factor counts the groups, whether reasoning is being judged, or how precise the answer must be. The case of equivalent forms arises from the option list itself.